An IT technician at a small accounting firm sets up a colleague's Windows desktop so that Claude Code can repeat a coding task unattended. Git for Windows is installed, yet the script that should restart the work keeps failing, and he can't see why.

The Ralph Loop plugin's README describes a likely cause. The plugin depends on a Stop hook, the bash script `hooks/stop-hook.sh`, which intercepts Claude's exit and sends the same prompt again. On Windows, the `bash` command may resolve to WSL bash, which is often misconfigured, instead of Git Bash, and the hook can fail as a result. Having Git for Windows installed therefore doesn't settle which bash gets called. The README's workaround is to name Git Bash explicitly in the cached plugin's `hooks/hooks.json`:

```json
"command": "\"C:/Program Files/Git/bin/bash.exe\" ${CLAUDE_PLUGIN_ROOT}/hooks/stop-hook.sh"
```